Sessions and scheduled deployments in Claude Managed Agents (beta) both have an `initial_events` list for the events that begin the work, but the accepted types aren't identical. The deployment version, used to kick off each cron-triggered run, takes one type beyond `user.message` and `user.define_outcome` that a directly created session can't have in its list. That type is `system.message`.